**How an em dash can break a PowerShell script**

An em dash is enough to stop a script from parsing in Windows PowerShell 5.1. When the file lacks a byte order mark, it is read as ANSI, and the dash turns into garbled text that includes a `"` character, ending a string early. This kind of failure reached a shipped file, `clear-addin-cache.ps1`, without any check on macOS noticing. In Anthropic's claude-for-msft-365-install plugin, the safeguard is a requirement that every `.ps1` file be pure ASCII, enforced by `scripts/check.py`.